`$client->beta->sessions->create` starts a Claude Managed Agents (beta) session in the Anthropic PHP SDK and can mount a GitHub repository in the same call. It references an agent that already exists (`agent`) and an environment (`environmentID`), sets `asyncTools`, attaches a vault of MCP credentials (`vaultIDs`), and describes the repository in `resources`.

```php
$session = $client->beta->sessions->create(
    agent: $agent->id,
    environmentID: $environment->id,
    asyncTools: ['type' => 'enabled'],
    vaultIDs: [$vault->id],
    resources: [
        [
            'type' => 'github_repository',
            'url' => 'https://github.com/org/repo',
            'mount_path' => '/workspace/repo',
            'authorization_token' => 'ghp_your_github_token',
        ],
    ],
);
```